**Sending metrics, logs, and traces to a collector**

To ship metrics and logs from Claude Agent SDK agents to an OpenTelemetry collector over OTLP, enable telemetry, select the `otlp` exporter for each signal, and give the protocol and the collector's address:

```bash
CLAUDE_CODE_ENABLE_TELEMETRY=1
OTEL_METRICS_EXPORTER=otlp
OTEL_LOGS_EXPORTER=otlp
OTEL_EXPORTER_OTLP_PROTOCOL=http/protobuf
OTEL_EXPORTER_OTLP_ENDPOINT=http://collector.example.com:4318
```

The endpoint shown is a placeholder for your collector. Traces take two more lines, one choosing the exporter and one setting a beta variable that only traces depend on, `CLAUDE_CODE_ENHANCED_TELEMETRY_BETA`:

```bash
OTEL_TRACES_EXPORTER=otlp
CLAUDE_CODE_ENHANCED_TELEMETRY_BETA=1
```